**I need Claude to attach files to web forms, but the browser runs on another host. What has to be in place before I enable uploads? Downloads too?**

With the browser toolset (beta, Claude Python and TypeScript SDKs), `file_upload` stays off for a remote browser until your driver checks upload paths where the browser runs. It does so with a `BetaFilePolicy` of its own. Such a policy vets each upload's paths and document IDs, and it determines whether Claude sees a download's path. The shipped `BetaLocalFilePolicy` (`BetaNodeFilePolicy` in TypeScript) doesn't qualify, since it checks the SDK process's filesystem. Enabling `file_upload` also requires a `confirm` callable.

For downloads, have the remote browser refuse them, unless the browser's own host has the confined download setup.